# Lecture Notes: Attributing Token Usage to Product Features

**The problem.** A writing app uses Claude for three features: outlining, rewriting and overnight bulk summaries. The team knows its overall token spend but cannot say which feature drives it.

**The vocabulary.** Claude Platform traces requests with OpenTelemetry, a vendor-neutral standard that most observability platforms support. A *trace* is the complete record of a single request passing through a system. A *span* is one of its steps, for instance a model request or a tool use.

**Why it answers the question.** A Claude request can be shown inside the application's own traces, tied to the feature or the user that sent it. With that link, a request from the rewriting feature is distinguishable from an outlining one.

**Which kind of tracing.** There are two, SDK tracing and API tracing, and they can be combined. For this problem any arrangement supplies the data, because all three report:

1. token usage
2. Messages API requests
3. Message Batches API requests
4. Sessions API requests

If the overnight summaries go through the Message Batches API, they are therefore covered along with the interactive Messages API calls.

**Where the data is read.** The team views traces in the observability platform it already runs. Spans from the Claude API and the Anthropic SDK use attributes from the OpenTelemetry GenAI semantic conventions. A platform that supports those conventions can recognize the spans with no extra setup; the benefit depends on that support.

**Extension exercise.** The same traces can be used to build evals from real traffic. Describe how linking requests to features would let the team assemble a separate eval for rewriting.